Reading the organization-wide audit log on Claude Platform on AWS, including its access transparency events, is done with `GET /v1/compliance/activities`. This log is the Compliance API's Activity Feed. The Compliance API must first be set up for the organization, and requests to the route return an error until then. The IAM permission that a caller needs for the route is `aws-external-anthropic:ListComplianceActivities`.